**Q: My schedule is in Google Calendar and my notes are in Notion. Can an AI agent work with those so its help actually fits my life?**

Yes, that is one of the things MCP (Model Context Protocol) can enable. MCP is an open-source standard that links AI applications to external systems, and through it agents can access your Google Calendar and your Notion content. With that access, the agent acts as a more personalized AI assistant, because it can draw on your own calendar and notes when it helps you. Both services are examples of the outside systems that MCP connects an agent to.